A missing or failing operating system account broker affects people who use it for Microsoft Entra ID sign-in to their organization's LLM gateway or its proxy for Amazon Bedrock. Anthropic's changelog for December 14–18, 2026 lets admins have that sign-in carry on in the browser in such cases. The option is for organizations using Claude Desktop on third-party (3P), in which Claude runs through a provider of the organization's choosing, such as Amazon Bedrock.